Nadia is deciding whose identity her data-import job should carry when it calls the Claude API. She had planned to point the job at her own user, or failing that to type in a machine account's display name.

A Claude API federation rule settles this with `target`, the identity that tokens minted via the rule act as. At creation it is currently always a `service_account` target, identified by the tagged ID in `service_account_id`:

```json
{
  "target": {
    "type": "service_account",
    "service_account_id": "svac_01SDCCSbTxrXDpWc1phhtcfK"
  }
}
```

The display name cannot select the account. `service_account_name` reports the service account's display name at read time and is ignored on writes. Nadia looks up the ID of a service account that already exists in her organization, because an invalid reference is rejected with 400.